A property-management startup wants its maintenance agent to hold two permissions on a work-order tool. The developer first wrote them as a JSON array, then considered leaving them out. The company's login server is Keycloak.

In self-hosted Claude Managed Agents, workload authorization grants (beta) let the server obtain an OAuth token for an agent, requested through a `wag` credential in a vault. The credential's `scope` is a space-separated list, so both permissions go in one string. With made-up scope names:

```json
{
  "type": "wag",
  "mcp_server_url": "https://mcp.example.com/tickets",
  "scope": "tickets:read tickets:write"
}
```

That object is the request's `auth` value. When `scope` is omitted, the authorization server's rules determine the access. With Keycloak, `scope` should always be set, so omitting it is the wrong choice for this startup.